**From request-wide settings to per-tool settings in Claude computer use**

Two settings that used to be declared once are declared item by item with `computer_toolset_20260801`. Fine-grained tool streaming came from a beta header, `fine-grained-tool-streaming-2025-05-14`, which now triggers a 400 error when it accompanies the toolset. Simply deleting it turns the feature off silently, so every user-defined tool that depends on it gets `eager_input_streaming: true`. The other setting sat on the computer use entry itself and now lives under `configs`, where all enabled members must share one value. That option is `defer_loading`.